# How Claude Desktop on 3P treats regions and routes when it switches models

Claude Desktop on third-party (3P) builds its model picker from `inferenceModels`, a list that the administrator configures. In version 20.10192.0 or later, the app can move work to another listed model without asking the user. It does so when a model is overloaded or fails, and when a model has been removed from the list.

To work out a model's region or gateway route, the app looks at the parts of the ID that surround the model's name. In `eu.anthropic.claude-opus-5`, that part is `eu.anthropic.`. The two kinds of switch use these parts differently.

**Overload.** This switch covers scheduled task runs, project chats, and the other chats and tasks of a project that has a project chat. Other chats, tasks, and Code sessions keep their model. The replacement must carry the same parts, so work on `eu.anthropic.claude-opus-5` can continue only on another `eu.anthropic.` model.

**Removal from the list.** This switch covers chats, tasks, scheduled tasks, projects, and Code sessions. Matching parts are a preference here and not a requirement. The app may also pick an ID whose parts match those of the first entry in the list, which can place the work in a different region or on a different route. When no model replaces the one that left, the work continues on the default model, which is the first entry, wherever that model runs.

**The global exception.** Work on a `global.anthropic.` model is not limited to IDs with matching parts. In both the overload case and the removal case, it can continue on any ID in `inferenceModels`.